While debugging an upload job in a Claude Code cloud session, Nkechi prints the session's variables and finds one she never defined:

```text
AWS_ACCESS_KEY_ID=proxy-injected
```

She wonders whether a teammate mistyped a key, or whether this value is something her code can use to log in to AWS.

Neither is the case. When an AWS or Google Cloud variable such as `AWS_ACCESS_KEY_ID` holds the value `proxy-injected`, the session itself set it as a placeholder. It is not a real credential.

To give the job real credentials, Nkechi adds network secrets. A cloud environment, the configuration each cloud session runs in, can store network secrets alongside its network access setting, environment variables and setup script.